An MCP resource is data that an MCP (Model Context Protocol) server offers for people to attach to their messages. A document is a typical example, such as the agenda for a company workshop. Claude Code and the Claude app both list a connected MCP server's resources in a menu. The person writing to Claude chooses one from that menu, and the data travels with the message, so Claude has it when working on the request.